A podcast editing assistant reports `predecessor_missing` from the Claude API, though its developer never meant to remove any reasoning. That kind comes from preserved thinking's chain check and means a `thinking` block is absent from the middle of the replayed sequence.

Four places in the code are the usual suspects. A filter on `type == "thinking"` may be discarding blocks. A serializer may drop block types it does not know, or skip `thinking` blocks that are empty. A hand-rolled stream parser may lose the `signature_delta`. A strip-and-retry path may remove thinking without recording what it removed.

One near miss has a different symptom: a serializer that keeps the block but drops its empty `thinking` field gets a 400 instead. The goal of the repair is for the replayed blocks to be a contiguous window of the originals, with any forced strip deterministic and recorded.